**Q: I compare two prompts for my Claude API app by showing a judge model both answers. The old prompt's answer always goes first. Does the order matter?**

Yes. An LLM judge, meaning a model that scores other outputs, is subject to position bias in pairwise comparison: the slot an answer occupies can affect the verdict. With the old prompt always in slot A, you cannot separate a preference for that prompt from a preference for that slot.

There are two remedies. One is to randomise the A/B order for each case, so neither variant is tied to a position. The other is to score every pair in both orders and average the two results. Pick either before reading anything into your win rate.